**Q: Is there any regular video session where the people who build Claude Code go over what's new?**

Yes. Anthropic has a webinar titled "What We Shipped: Feature Updates, Tips, and Live Q&A with the Claude Code Team," and it is available on demand. Anthropic describes it as a monthly look at what the Claude Code team has shipped and at how to get the most out of Claude Code. In the team's words, "We'll walk through the latest features, share tips from our own workflows, and answer your questions live." The featured speakers are Adam Wolff and Thariq Shihpar, both of Claude Code at Anthropic, and Kacie Jenkins of Claude Code Marketing at Anthropic.